**How does Anthropic's side reach my container in a self-hosted Claude Managed Agents setup?** And who decides which sites the agent's shell commands may contact?

The link is an outbound-polling worker: it polls outward from your infrastructure, while the agent loop keeps running at Anthropic. With `config: {type: "self_hosted"}` on the environment, the agent's `bash` commands, its file operations and its code all execute inside a container that you control. As for outbound traffic (egress), that decision is yours. The environment's `networking` block, which sets `limited` or `unrestricted` access for cloud containers, does not apply to a `self_hosted` environment. Any limit on what those commands can contact has to be enforced by your own infrastructure.